**`tool_use_id` versus `custom_tool_use_id` in client replies (Managed Agents, Python)**

`tool_use_id` names the call in a `user.tool_confirmation`, and `custom_tool_use_id` names it in a `user.custom_tool_result`. Each field takes the `id` of the tool-use event itself. A confirmation adds `result`, either `"allow"` or `"deny"`; a result adds `content` and `is_error`. Both Claude Managed Agents replies go out through the beta events call. Below, `sessions` is `AsyncAnthropic(max_retries=10).beta.sessions` and `call` is the tool-use event:

```python
await sessions.events.send(session.id, events=[{
    "type": "user.tool_confirmation",
    "tool_use_id": call.id,
    "result": "deny",
}])
```